`reg-gap-analysis` and `policy-monitor` are two skills in the `privacy-legal` plugin of Anthropic's claude-for-legal repository, and they are different tools for different directions of change. Gap analysis, the job of `reg-gap-analysis`, handles incoming regulations by comparing a new regulation with current policy and practice. The policy monitor, `policy-monitor`, handles internal practice drift, meaning drift between a team's policy and its actual practice.